Painful rewrites follow when a Model Context Protocol (MCP) server is given the wrong shape early on. To avoid that, one skill in Anthropic's mcp-server-dev plugin has Claude put discovery ahead of code: no scaffolding begins before the Phase 1 use-case questions have answers. Those questions go out together in a single conversational message rather than one at a time. When the developer's first message has already covered them, Claude is told to move directly to a recommendation. These instructions belong to `build-mcp-server`.